Divya Green manages a team where some people write code with Claude Code, others use claude.ai in the browser, and one service calls the Claude API. When a developer complained about a rough afternoon, she wanted to know whether the trouble touched the coding tool, the website, or the API model her service depends on.

The Claude status page can answer that, because its request-based uptime, the share of requests that succeed, is not one blended figure. Since the change Anthropic announced on December 11, 2026, it is reported separately for each Claude API model class, for claude.ai, and for Claude Code. Divya can look at the Claude Code line for her developer's complaint and at the relevant model class line for her service.